**The `--channels` flag and the Claude Code Telegram plugin**

`--channels` is the Claude Code flag that the Telegram plugin's MCP server requires before it will connect. After installing the plugin and configuring the token, the user exits the session and starts a new one:

```sh
claude --channels plugin:telegram@claude-plugins-official
```

Without this relaunch the server won't connect. The plugin's README also advises confirming that the session is running with `--channels` if the bot doesn't respond to a direct message.